# Worked example: pausing a Claude Code worktree and coming back

Mira starts an interactive Claude Code session in its own git worktree, a separate checkout with its own branch:

```bash
claude --worktree feature-auth
```

Claude creates `.claude/worktrees/feature-auth/` on the branch `worktree-feature-auth`. By evening the worktree holds two new commits, one untracked test file and a gitignored `.env` that she edited.

Before exiting, she copies `.env` somewhere else. At exit Claude counts changed or untracked files, uncommitted work in checked-out submodules and new commits as work, but gitignored files don't count and can be lost.

Her commits and the test file do count, so Claude prompts her to keep or remove the worktree. Removing would delete the directory, its branch and all the work in them. She keeps it, which preserves both, and notes the session ID printed on exit.

The next morning she runs this from the main checkout:

```bash
claude --worktree feature-auth --resume <session-id>
```

The name is the folder name under `.claude/worktrees/`, typed with `/` in place of any `+`. For a folder called `feature+auth` she would type `feature/auth`.

Later the worktree ends up on another branch, `auth-final`, which has commits past the worktree's starting commit. Exiting now brings a keep-or-remove prompt as well. Both answers preserve `auth-final` and its commits. Mira chooses removal, which deletes the worktree directory and `worktree-feature-auth`, the branch Claude created with it.